An engineer on a spreadsheet-auditing agent raises the effort level to `max` and adds an alert for any response that lacks reasoning. The alert fires repeatedly in the middle of tool loops, and she suspects the setting isn't applied.

The pattern is normal for thinking with tool use in the Claude API. Most of the reasoning typically lands in the first request after user input. A later request that does nothing except process tool results can skip thinking, and this holds at any effort level, `xhigh` and `max` included.

A missing `thinking` block after a `tool_result` therefore doesn't show that effort was ignored. She should drop the per-request alert and view the loop as one assistant turn, running from the user's input to Claude's full response, with reasoning usually concentrated at its start.